The plugin-structure skill is one of seven skills that make up plugin-dev, the Plugin Development Toolkit kept in the GitHub repository anthropics/claude-plugins-official. Its subject is how a Claude Code plugin is put together: it offers guidance on plugin architecture, on directory layout and on best practices. The other six skills in the toolkit are hook-development, mcp-integration, plugin-settings, command-development, agent-development and skill-development.